**Using Claude Code in a repository prepared for other coding agents**

A team whose repository already holds instructions for other coding agents does not need a new `CLAUDE.md`, an import, or a settings change to start with Claude Code. From v2.1.277 onward, Claude Code can take the existing `AGENTS.md` directly as project instructions. It does so by default as long as neither the working directory nor any directory above it has a `CLAUDE.md` or `CLAUDE.local.md`. Direct reading is unavailable in some sessions, where the fallback is a `CLAUDE.md` that imports `AGENTS.md`.